On the Claude API, Linked billing is available through the Messages API with beta status, and that status covers all models. The feature lets customers pay for the Claude usage in your product through their own Claude organization. It belongs to Claude Platform OAuth, a Beta Service whose endpoints, parameters and behavior can change during the beta and which might not be suitable for production use. Only requests that send `billing_policy` need the beta header, `user-profiles-billing-2026-10-01`.